**Q: How do I give Claude Code an MCP server when running it through the Claude Code Base Action? I don't see a dedicated input for it.**

You pass it through `claude_args`, the input that forwards arguments to the Claude CLI. In `anthropics/claude-code-base-action@beta`, MCP configuration goes in the `--mcp-config` flag, which takes either a path to a JSON file or the JSON itself as a string.

With a file:

```yaml
claude_args: |
  --mcp-config "path/to/mcp-config.json"
  --allowedTools "Bash(git:*),Read,Glob,Grep"
```

Inline:

```yaml
claude_args: >-
  --mcp-config '{"mcpServers":{"server-name":{"command":"node","args":["./server.js"],"env":{"API_KEY":"your-api-key"}}}}'
  --allowedTools "Bash(git:*),Read,Glob,Grep"
```

Both forms use the same flag. The inline form wraps the JSON in single quotes and needs no separate config file.